**`server/discover` and the Skills extension**

`server/discover` is the MCP method whose response declares the Skills extension, which lets a server give skills to Claude. The server adds three things to that response: the supported revision `2026-07-28`, a `resources` capability, and the extension's identifier under `extensions`. The example omits the response's other members.

```json
{
  "supportedVersions": ["2026-07-28"],
  "capabilities": {
    "resources": {},
    "extensions": { "io.modelcontextprotocol/skills": {} }
  }
}
```